`AnthropicServiceException` is the Anthropic C# SDK's exception for the case where the service reported an error. When the response body names an error type, the exception carries it as the parsed `ErrorType`, for example `InvalidRequestError`, `RateLimitError` or `OverloadedError`. `AnthropicApiException` is the non-2xx form of it and adds two properties, `StatusCode` and `ResponseBody`.

```csharp
try { await client.Messages.Create(parameters); }
catch (AnthropicServiceException e)
{
    Console.WriteLine(e.ErrorType);
}
```